**Q: I've always assumed AI companies ignore robots.txt. Is there any point in adding rules for Anthropic?**

Yes, the rules are worth adding. Anthropic's bots respect "do not crawl" signals by honoring the industry standard directives in robots.txt, the file where a site states its crawling preferences. This applies to all three of Anthropic's robots: ClaudeBot (content for model training), Claude-User (retrieval when a user asks Claude something) and Claude-SearchBot (search result quality).

A directive that keeps ClaudeBot off a whole site looks like this:

```
User-agent: ClaudeBot
Disallow: /
```

Editing robots.txt is also the required way to opt out of Anthropic's crawling. Other approaches, such as IP blocking, may not work correctly or last.